Single sign-on adds two entries, `api.workos.com` and `sso.claude.com`, to a base set of domains that the network must permit. That base set is the third-party platform domains together with `claude.ai`, `api.anthropic.com`, `assets-proxy.anthropic.com`, `challenges.cloudflare.com`, `hcaptcha.com`, and `*.hcaptcha.com`. An organization that restricts Claude by IP allowlist also needs members' public IP addresses on that list. These are the network prerequisites for running the Claude for Microsoft 365 add-in under the Enterprise Admin Console.